**Would turning on just `web_search` do for a Claude Managed Agents agent that must report today's competitor prices?**

Enable both web tools. A job that reads live prices needs `web_search` and `web_fetch` set to `enabled: true` on its agent. In Python, that is done in the `configs` list of the built-in `agent_toolset_20260401` entry:

```python
"configs": [
    {"name": "web_fetch", "enabled": True},
    {"name": "web_search", "enabled": True},
],
```

The agent setting is only half of the setup. If the session's environment uses `limited` networking, the two tools reach only the hosts in `allowed_hosts`, and with no hosts listed they return no page or search result. List the pricing sites there as well, keeping in mind that a listed host also becomes reachable from the sandbox.